**Writing the handler now. With `auto`, do I only need branches for "ran" and "blocked"?**

Add a third branch. The `auto` permission policy in Claude Managed Agents (beta) has the server evaluate every tool call before it runs, and each evaluation ends in one of three ways:

- **Allowed:** the server determines that the call is safe and permits it, just as the `always_allow` policy would.
- **Denied:** the server evaluates the call as high-risk and refuses it.
- **Paused:** the server reaches no determination, so the call waits for your approval, just as it would under the `always_ask` policy.

The paused case is the one a two-branch handler misses. Your application answers it by sending a `user.tool_confirmation` event with `result` set to `"allow"` or `"deny"`.